**Question:** My team keeps our business data modeled in Looker, and a coworker told me Claude has a plugin for it. Is that true, or was she thinking of something else?

**Answer:** She was right. The Claude plugin marketplace on claude.com has a listing named Looker, and it carries the "Anthropic verified" label. The listing describes the plugin in one line: "Connect to Looker and interact with your data using LookML." That gives the plugin two stated jobs. It sets up a connection to Looker, and it lets you work with the data there, with LookML as the means of doing so. When you look for it in the marketplace, the plugin's name is simply Looker.